The founder of a small product design studio receives a long agreement as a PDF. She reads the opening pages, finds them reasonable, and figures that the attachments at the end are administrative.

According to the gotchas file of the contract-review skill in Anthropic's Small Business plugin, the back is where she should worry. Contracts over 20–30 pages often have their most dangerous terms in exhibits, schedules, or "Order Forms" at the end. If a PDF is read only up to page 15, key terms are silently missed.

The file illustrates this with a 40-page MSA (master services agreement). A review reads pages 1–10 and produces a "clean" summary, while Schedules A–D, starting on page 28, contain the IP assignment and the liability cap. Nothing in such a summary would show the studio founder that those terms had gone unread.